A presentation designer at an investment bank spends evenings reworking slide content so that it fits the firm's house style. Her workaround is a long written description of the bank's layouts, pasted into Claude before each pitch deck.

Anthropic's financial services plugins offer a command for this. `/ppt-template` teaches Claude a firm's branded PowerPoint layouts. With the plugins added from the Financial Services marketplace, she types it during a session:

```
/ppt-template
```

The command is one of the ways to customize these plugins, which are designed as starting points that each firm adapts to its own workflows. If the bank also wants its terminology, processes and formatting standards reflected, those can be added to the plugins' skill files, either by asking Claude or by editing the bank's own copy of the repository.